**Q: My polling loop marks a job complete the moment the Claude Managed Agents session flips to `idle`. Occasionally it turns out a workflow was still going. Isn't `idle` the "done" signal?**

Not by itself. In the Managed Agents beta (header `managed-agents-2026-04-01`), `idle` tells you that the agent is waiting for input, such as a user message or a tool confirmation. A session can show that status while a workflow run remains open, which matches what your loop hit.

Sessions that finish their work do end up `idle`, so the status is consistent with completion, but it does not prove it. Change the loop so that it accounts for open workflow runs before it declares the job complete.